**Q: `curl -I https://api.anthropic.com` works, but Claude Code says `Connection refused`. Same shell. How?**

Claude Code may not be calling that host at all. When `ANTHROPIC_BASE_URL` is set, Claude Code sends model requests to that address instead of `api.anthropic.com`. A leftover value pointing at a local proxy or gateway that is no longer running produces `Connection refused` even though `curl` reaches the API.

Check the variable in your shell:

```bash
echo $ANTHROPIC_BASE_URL
```

In PowerShell:

```powershell
echo $env:ANTHROPIC_BASE_URL
```

Look in the `env` block of your Claude Code settings files too, since it can be set there. If you find a stale address, remove it from your shell profile or settings, then start Claude Code from a new terminal.